**New messages as a cause of `thread_not_found`**

`thread_not_found`, the 404 on a Claude API message thread (beta) that can't be continued, can be triggered by what a continue request adds:

- the first image in a conversation that had none,
- a `compaction` block that has a summary,
- with async tools, a `tool_result` with `status: "running"` or a later `tool_result` for that call.

Put such async results in the replay create request, which accepts every result a request without `thread` accepts. One in a later request can fail again right after a replay, which doesn't always mean the conversation couldn't be stored.